Marta, a platform engineer at a logistics company, wants Claude's browser-started coding sessions to run on a Linux server that her team operates, but she can't hold an interactive session on that server. The manual setup of a Claude Code self-hosted environment fits. Self-hosted environments are in public beta on Team and Enterprise plans, and they run cloud sessions through runner processes that the organization deploys.

The manual setup has four steps:

1. Create the environment on claude.ai.
2. Start a runner from a terminal on the host.
3. Return to claude.ai and verify that the runner appears.
4. Route a session to the environment.

If someone who holds the Owner role has already created the environment and handed Marta its secret, she starts at step 2. The host must run Linux or macOS, or be a Linux container, with Claude Code v2.1.224 or later.